Not every call in an integration that bills usage to a customer's Claude organization has to opt in to the beta. The requirement covers only Claude API requests that send `billing_policy`, and all other requests can go without it. For Linked billing, which is available in beta with the Claude API as its listed platform, the beta header those requests carry is `user-profiles-billing-2026-10-01`.